The customer role in the Zoom Cobrowse SDK belongs to the user who shares their browser session with support staff. Its `role_type` value is 1:

```
role_type=1
```

The customer side is integrated into the website itself, through either CDN or npm, and it requires a JWT. The zoom-cobrowse-sdk skill in the partner-built Zoom plugin lists it as one of the SDK's two roles, the other being the agent.